# Design Note: Models and Context in Third-Party Claude Desktop v1.21459.0

**Scope.** This note covers four changes that Claude Desktop v1.21459.0 (2026-07-14) made for third-party (3P) deployments. Together they touch where inference runs, which variant a user starts with, and how much context the tools consume.

**Endpoint.** The release added support for the `eu` and `us` multi-region endpoints of Vertex AI. The newest models needed these endpoints when used with EU and US data residency.

**Default variant.** Models are described in the `inferenceModels` setting, which gained a `prefer1m` subfield. It makes a model's 1M-context variant the default selection in the model picker, and it does so when paired with `supports1m`. A design that wants the large variant preselected should plan for both subfields on the model.

**Delivery.** Some deployments hand out configuration from a bootstrap server. Starting with this release, model configuration delivered that way was forwarded to Claude Code sessions.

**Tool schemas.** A larger window is one response to crowded context, and loading less is another. With `toolSearchEnabled` turned on, Code and Cowork sessions load MCP (Model Context Protocol) tool schemas on demand and do not put every schema in context up front. The benefit is clearest when many tools are configured.

**Dependencies to verify.**

| Setting | Depends on |
|---|---|
| `prefer1m` | `supports1m` |
| `toolSearchEnabled` | An inference endpoint that forwards `anthropic-beta` request headers |